**The `limit` parameter of List RBAC Role Permissions**

`limit` is an optional query parameter on the Claude API endpoint `GET /v1/organizations/rbac_roles/{rbac_role_id}/permissions`, which lists the permissions of an RBAC (role-based access control) Role and is available to Claude Enterprise organizations only. It sets the number of items returned per page. The minimum is `1`, the maximum is `1000`, and a request that omits it uses the default of `20`.

```bash
curl "https://api.anthropic.com/v1/organizations/rbac_roles/$RBAC_ROLE_ID/permissions?limit=100" \
    -H 'anthropic-version: 2026-10-21' \
    -H "Authorization: Bearer $ANTHROPIC_API_KEY"
```